`MaxIdle` in the Go SDK sets how long `EnvironmentWorker`, the helper serving self-hosted Claude Managed Agents (beta) sessions, waits on an idle session before finishing with it. Its counterparts are `max_idle` in Python and `maxIdleMs` in TypeScript, and the values are written differently:

| SDK | Wait 5 minutes | No limit |
| --- | --- | --- |
| Python `max_idle` | `300` | `None` |
| TypeScript `maxIdleMs` | `300_000` | `0` |
| Go `MaxIdle` | `anthropic.Ptr(5 * time.Minute)` | `new(time.Duration)` |

Idle time with a `requires_action` stop reason is excluded from the count in all three.